Seven steps replace a Claude Enterprise MCP tunnel whose page shows "This is a beta tunnel":

1. Set up a new tunnel.
2. Add the new connectors.
3. Move members to the new connectors.
4. Remove the old connectors.
5. Stop the old install.
6. Archive the old tunnel.
7. Delete the old credentials.

The old connectors remain in place through the first three steps and are removed only at step 4, after members connect.